Turning effort up again and again on a failing Claude model tier is a poor bet during an eval-driven cost search, because quality does not climb reliably enough with effort. So after some configuration has already passed the quality floor and become the incumbent, the search gives a failing tier only one or two more effort levels. Before that first pass, the top tier has no incumbent and its climb is not bounded by cost. This limit is the cap on the rightward walk in the model × effort cost walk.